**Why Claude Desktop may refuse to connect to an SSH server**

Most SSH servers whose only key exchanges are in the `diffie-hellman-*` family get refused by Claude Desktop when a user tries to connect for an SSH remote session. An administrator preparing hosts should look at both the session's host and every jump host on the way to it, since each of them has to offer one particular key exchange. That key exchange is `ecdh-sha2-nistp521`.